**I'm debugging a hook in Claude Code and I'm tired of expanding the transcript by hand. Can tool output be shown in full all the time?**

Turn on `verbose`, either as **Verbose output** in `/config` or in any settings file (user, project, local or managed):

```json
{
  "verbose": true
}
```

Claude Code then prints each tool call's complete input and output inline as the call happens, which helps with hooks, MCP servers and long shell commands. The default is `false`, which gives truncated summaries.

If it appears to have no effect, look for an override. A `viewMode` value, which sets the starting transcript view, or a sticky `/focus` selection beats `verbose` in every session. Also, a value that an older version left in `~/.claude.json` is used when no settings file defines the key.